**Q: Odd one. I never configured a write block, yet Claude Code refuses to write outside my working directories. Is it on by default now?**

It isn't. `permissions.blockWritesOutsideWorkingDirectories` (Claude Code v2.1.314 or later) is unset by default, and in that state your permission mode governs writes outside the working directories.

One condition activates the block without the key being set: it is on while Claude Code is unable to read the `permissions` object in your managed settings, meaning the settings your organization deploys. That is worth checking on a managed machine. Look at your other settings files as well, because a `true` in any file the session loads, including a repository's, turns the block on.